Applications differ in how much they value availability, performance and predictable costs: an interactive product and an overnight job rarely want the same mix. On the Claude API, the feature meant for striking that balance is service tiers. Anyone planning around it should know that Anthropic marks service tiers as legacy, and that one of the three tiers, Priority Tier, is open only to organizations with an existing capacity commitment. The other two are Standard and Batch.